**Timeline: a travel-planning assistant compacts between tool calls**

This sequence follows a harness on the Claude API that uses on-demand compaction (beta `compact-2026-09-04`), which summarizes earlier messages into a signed `compaction` block.

1. **Request A is sent** with messages 1 to 31. The model replies with a call to a flight-search tool, stored as message 32.
2. **The history crosses the harness's size limit.** Compacting messages 1 to 32 would be rejected, because the last assistant turn is still waiting on a tool result. The harness waits.
3. **Request B is sent** with messages 1 to 33, where message 33 is the tool result. The harness saves the body of B.
4. **The compaction request starts.** It reuses B's `messages` exactly, runs on the conversation's model under B's `system`, `tools` and `thinking` settings, and adds `"compaction": {"type": "summarize"}`. The beta header goes with it.
5. **The traveler keeps chatting.** Requests C and D go out against the full history, from message 1 onward, while the summary is being written. The harness only appends and leaves everything already sent untouched.
6. **The block arrives.** The next request drops messages 1 to 33, puts the block first as an `assistant` message of its own, and keeps message 34 and everything after it.

Step 4 copies B's messages exactly because the kept turns have to follow the summarized messages directly. Message 33 is the last one summarized and message 34 is the first one kept, so no gap or overlap exists between them.

The header is not a one-time flag. The request in step 6 and every later request that carries the block must send `compact-2026-09-04` as well.